**String or enum? Reading a PHP `type` property after the 2026-10-21 upgrade**

Two questions decide how the upgraded Claude PHP SDK represents a `type` property: is it required, and can it hold just one value? When both answers are yes, it is a string preset to that value, following the pattern of `Anthropic\Messages\TextBlockParam`. That covers the text block whose enum case used to be `Anthropic\Beta\Sessions\Events\ManagedAgentsTextBlock\Type::TEXT`, and almost every other case is also a Managed Agents class under `Anthropic\Beta`. An optional property, for example on `Anthropic\Beta\Environments\BetaPackages`, stays an enum. To set one of the string properties explicitly, hand the string to `withType()`.